**Does the description matter on a Claude entry point tool?**

*My marked tool exists so people can launch the MCP App from the Artifacts page. Since a person clicks it, can the `description` be a throwaway?*

Write it properly. Marking a tool as a global entry point lets Claude list your MCP App on the Artifacts page, but that page isn't the only route to the tool. Claude can also call the same tool during a conversation in which your connector is turned on. The `description` therefore has to serve conversations as well as direct launches, so have it say clearly what the tool opens or does.